`advisor_20260301` is the tool type that declares the advisor tool (beta) in the Claude API. This server-side tool lets the request's main model, the executor, consult a higher-intelligence advisor model for planning. A basic definition has three fields: `type`, `name` set to `advisor`, and `model`, which names the advisor model.

```json
{
  "type": "advisor_20260301",
  "name": "advisor",
  "model": "claude-opus-5-6"
}
```

With this definition, Claude Opus 5.6 serves as the advisor.